**Q: If I pass `speed: "fast"` to my regular Claude Opus 5.5 deployment in Microsoft Foundry, it'll just ignore the field in the worst case, right?**

No, the request fails with an error. On Claude in Microsoft Foundry, each deployment sets its own speed and rejects a `speed` value that it doesn't support. A `claude-opus-5-5` deployment doesn't accept `"fast"`. It makes no difference that Claude Opus 5.5 as a model supports fast mode, because the deployment's support is what counts.

To get fast mode, meaning the same model with up to 2.5x higher output tokens per second at premium pricing, use a deployment of `claude-opus-5-5-fast`. Point your requests at that deployment and remove the `speed` field from them.